**Q: How slow can my OAuth endpoints be before Claude gives up on my remote MCP server?**

A: Two limits apply. Your discovery, registration, and token endpoints each get 10 seconds to respond to Claude's OAuth client. Refresh requests get a longer allowance of 30 seconds. Design the first three endpoints to answer well inside 10 seconds, and don't assume the 30-second window extends to them, because it covers refresh requests only. The limits are the same whether the user connects from claude.ai, Claude Desktop, Claude mobile, Claude Code, or Cowork, since all of those products share the same connector authentication infrastructure.